**Checklist for a missing Encryption keys section**

*Short version: need to register our KMS key with Claude, can't see anything called Encryption keys in the Console. What do I check, and in what order?*

Start with the view. The **Encryption keys** section, used for customer-managed encryption keys (CMEK), is on the Data retention page of the Claude Console, and you see it with **Organization** selected in the dropdown menu at the top of that page.

If you've selected **Organization** and the section still isn't there, one of two things is true: your role doesn't include it, or CMEK isn't turned on for your organization. For the second case, contact your Anthropic account team, which is who turns CMEK on.